Five tools come with the Dun & Bradstreet plugin that lets marketers and media teams explore audience segments within Claude. They are `atportal_taxonomy_search_request`, `atportal_taxonomy_search_status`, `atportal_taxonomy_search_download`, `atportal_taxonomy_search_download_status` and `atportal_user_profile`. Two of these names end in `_status`, one following `search` and the other following `download`. The plugin that supplies this set is listed in the Claude marketplace as D&B Digital Audiences.